In the Anthropic PHP SDK for the Claude API, `stopDetails` is a structured object included on a message whose `stopReason` is `'refusal'`. It describes the refusal through two properties: `category` classifies it, and `explanation` gives an account of it. Given a response stored in `$message`, the two values are read like this:

```php
$message->stopDetails->category;
$message->stopDetails->explanation;
```